**Which file should I open to change how a Contract Reasoning run behaves?**

Open `SKILL.md` in the `skills/contracts` folder of Anthropic's experimental Claude for Healthcare plugin. It holds the whole flow in one file, and the session that you talk to is what runs it. The stages it covers are bootstrap, plan, scope, sweep, triage and the chat answer. The plan stage contains the flow's one confirmation pause, where the session shows you its plan and waits for your go before reading the contracts. The skill's README names `SKILL.md` as the file to read if you want to understand run behavior and the file to edit if you want to change it.